To understand the plot, character and thematic devices that make up a screenplay's story, Jumpcut's team chose to split each script into its core components and analyze it over several steps. Anthropic's case study calls this design a multi-step, agentic architecture, and notes that standard LLM summaries miss a screenplay's nuance and subtext. The architecture is what Jumpcut built into ScriptSense, its Claude-powered tool for producing script coverage.